Before trusting a new monitoring job, the lead developer of a genealogy app asks what she would have in hand if it ever caught the Access Transparency log contradicting its own past. `axt-verify`, Anthropic's verifier for Claude Platform's transparency log (beta), exits with status `1` in that situation and puts the evidence in its output. The evidence consists of checkpoints, the signed statements that commit to the log's entries at a given tree size.

- **The log shrank, or cannot prove it extends the checkpoint you saved.** The output carries both checkpoints and the proof, so the evidence stands on its own.
- **Two signed checkpoints share a tree size but have different root hashes.** The output carries both checkpoints.

Either result is a security finding. Keep the output and the state file, and report it to your Anthropic account representative or Anthropic support.